Reply mode and restricted runner pools are the two exceptions to clearing in the Claude Tag API, which is in beta for Claude Enterprise organizations and manages Claude in Slack. Clearing normally means setting a value to `null` so that it is inherited again. A request that does this to a stored reply mode, the setting for how Claude takes part in a channel, gets `400`. The same status comes back for an environment that is a restricted runner pool, one that only some members may use and that an organization owner chooses in claude.ai.